The Claude Marketplace includes service partners drawn from the Claude Partner Network. A customer can use it to connect with a consulting partner or system integrator, and Anthropic's September 23, 2026 announcement named Accenture, Boston Consulting Group and Deloitte as examples. The stated purpose of such a connection is to build the customer's AI strategy and roll Claude out across the organization.